Picture a reporting service built on Claude Platform on AWS. It can upload a data file once and reference it in later requests with the Files API, run code in Anthropic's managed sandbox with the code execution tool, call on any tool use capability, stream replies over SSE, and submit large volumes as batch requests. For spreadsheet or slide work it can use the pre-built Excel or PowerPoint Skill, ready without additional setup like the Word and PDF ones. Those Agent Skills, and custom ones, go in `container.skills`, the same parameter as on the Claude API.